The Raw Data Pipe is the Zoom Video SDK mechanism to use when an application needs frame-level access to video, according to the Raw Video Capture example in the partner-built Zoom plugin (anthropics/knowledge-work-plugins). The example lists four uses for it: AI/ML video processing, custom video effects, recording to custom formats, and video compositing. In its Windows C++ code the pipe has the type `IZoomVideoSDKRawDataPipe` and delivers raw YUV420 frames.